A conference-goer who watched an AI build a web app at AWS re:Invent 2025 wants to know what set the whole thing in motion, since nobody on stage seemed to press a button. The code is in Anthropic's riv2025-long-horizon-coding-agent-demo repository, which was built for that demo and is now archived and no longer maintained.

The trigger is a GitHub issue carrying a 🚀 reaction. A GitHub Actions workflow named `issue-poller.yml` runs on a cron schedule, every 5 minutes, and detects such issues. A second workflow, `agent-builder.yml`, then invokes AWS Bedrock AgentCore, the managed container service that hosts the agent. It does so through the Boto3 script `invoke_agent.py`, which passes a JSON payload with four items: the issue number, the title, the body and the session ID.